**Q: I've been chaining agents one after another for most projects. When is that actually the right call, and when am I overdoing it?**

Anthropic's March 2026 article on agent workflow patterns calls this a sequential workflow and recommends it in four situations:

- multi-stage processes where each step depends on the previous output
- data transformation pipelines where each stage adds specific value
- tasks that can't be parallelized due to inherent dependencies
- iterative improvement such as draft-review-polish cycles

It advises skipping the pattern when a single agent can handle the entire task effectively, or when agents need to collaborate rather than hand off work in order. Forcing a task into sequential steps when it doesn't naturally fit that structure adds unnecessary complexity, Anthropic says.